**How do I make the Claude Code GitHub Action run on a timer, like cron? Any gotchas?**

Give the workflow a `schedule` trigger and give the action step a `prompt` input:

```yaml
on:
  schedule:
    - cron: "0 9 * * *"
```

The `prompt` tells Claude what to do without waiting for an `@claude` mention. Two GitHub rules catch people out. Scheduled workflows run only from the default branch, so a schedule sitting on a feature branch will not fire. In public repositories, GitHub also disables the schedule after 60 days without repository activity. One more check comes from the action itself: GitHub attributes scheduled runs to a repository user, usually whoever last changed the `cron` schedule, and if that user is a bot you must list it in `allowed_bots`.